An operations analyst leaves a long data-cleanup agent running and walks away. An hour later he finds that it has been waiting the whole time for him to approve a tool call. In the interactive terminal he would have been alerted, but in his team's own application nothing fired.

Notification hooks in the Claude Agent SDK for TypeScript fit this need. Version 0.3.233 made Notification hooks fire for pending permission prompts on the SDK path, matching the behavior of the interactive REPL, the terminal session a person types into.

His team upgrades to 0.3.233 or later and registers a Notification hook in the application. When a permission prompt is pending, the hook fires, and their own code can forward an alert to him through whatever channel they already use.